**The recommended SKILL.md template**

The SKILL.md template that Anthropic recommends in "The Complete Guide to Building Skills for Claude" is a starting structure for a skill's main file. Authors are meant to adapt it and replace the bracketed parts with their own content. It consists of YAML frontmatter with `name` and `description`, a top-level heading carrying the skill's name, and three second-level headings. Its outline, with the content under each heading omitted:

```markdown
---
name: your-skill
description: [...]
---

# Your Skill Name

## Instructions

## Examples

## Troubleshooting
```